Cleaning up after staff turnover, Jamal, a school district administrator, sees spend-report rows with a missing name. He is tempted to treat every nameless row as someone who has left.

A missing name is weak evidence. In the public-beta Anthropic Terraform provider, the `anthropic_effective_spend_limits` data source describes users in `items.actor.user_actor`. There, `name` is the current display name, and it is null in three cases: the account is unavailable, it has been deleted, or it has no name set. `email_address` is null in two cases, when the account is unavailable or when it has been deleted.

The reliable signal is `deleted`, a Boolean that is true only when the underlying account has been deleted. Jamal filters on `deleted` to find removed accounts.